Dmitri handles offboarding at a consulting firm. His checklist includes a tedious item: go through the decks, docs, and dashboards made in Claude and remove the departing employee from each one by hand.

That item can go. Those decks, docs, and dashboards are Claude artifacts, and on Team and Enterprise plans, removing someone from the organization removes their access to artifacts at the same time. No separate artifact step is needed to end that access.

This also holds when the removal happens through the organization's identity provider, the system that manages staff accounts and sign-in. Whether Dmitri removes the consultant in Claude or the identity provider removes them from the Claude organization, artifact access ends along with the membership.